**Choosing which questions go into an eval**

When assembling test questions for an application built on Claude, aim for a mix that roughly mirrors real life: the same kinds of questions, with easy and hard ones in about the proportions that actually occur. Wherever you can, tailor the questions to the particular job the model will do. Both pieces of advice appear among the guidelines in "Building evals", a Claude Cookbook recipe published March 3, 2024.